**Keeping a record of how open runs were closed**

A client that wants a record of each run's ending should know what remains after a Claude Managed Agents (beta) session is removed with dynamic workflow runs open. An accepted delete leaves no `workflow_run` event for those endings. An accepted archive does leave one, though the stream stays silent about it, so you have to list the session's events. There you find the `phase_ended` of any phase that was still open and each run's `workflow_run.status_ended`, with the run's result given as `result.type: "stopped"`.